**Why new projects suddenly ask for a department**

Teachers at a training company report that creating a Claude project now brings up a request for a department value, and the operations manager wants to trace the cause. The department label is a tag key, a label that Claude projects can carry a value for. Its changes appear in the Compliance API feed at `GET /v1/compliance/activities` under the type `claude_project_tag_key_updated`.

The field to read is `prompt_on_new_projects`. A true value means that a person creating a project is now asked to supply a value for that key. It appears for two actions only: "prompt_on_new_projects_updated", where that setting itself was changed, and "unarchived", where an archived key became active again. She should search both, since a record of the key being reactivated also carries the field. With any other `action`, it is not present.